**If I understand Anthropic's advice, a stolen password should be useless for reaching production unless the attacker also has a company device. Correct?**

Correct. Anthropic's guidance "Preparing your security program for AI-accelerated offense" states that "Stolen credentials alone should never be sufficient to gain access." It recommends tying access to verified hardware rather than credentials. Production systems and sensitive internal tools should be reachable only from managed employee devices with attested hardware identity, and that check should be paired with phishing-resistant two-factor authentication (2FA), specifically FIDO2 or passkeys. The principle covers machines as well as people: Anthropic says that even calls between production services should be rooted in hardware identity.